A price comparison service limits page retrievals with `max_uses` on Claude's web fetch tool. Its error handler looks for one error code, yet some over-limit runs slip past it.

In the Messages API, `max_uses` caps fetches in a turn, and exceeding it shows up differently depending on how Claude made the call. When Claude calls web fetch directly too many times, the `web_fetch_tool_result` block, which carries the outcome of a fetch, is an error with the code `max_uses_exceeded`. When the extra call comes from code execution, the code execution run itself ends with an error.

The second path matters with dynamic filtering, where Claude filters fetched content with code. It comes with `web_fetch_20260209` and later, on Claude 4.6 and later models and Claude Mythos Preview, but not on Microsoft Foundry deployments hosted on Azure. The service's handler should check for `max_uses_exceeded` and for a failed code execution run.